**Supplying signing keys without OIDC discovery**

To give Anthropic a federation issuer's signing keys with no network fetch at all, put one or more JWK objects directly in the Claude API request as a `keys` array; an empty array falls below the minimum of one item. That is the `inline` type of the `jwks` object. If the keys are served from a fixed endpoint instead, pass its address as the required `url`, optionally adding `ca_cert_pem`. That is the `explicit_url` type. Both are options of Create Federation Issuer, `POST /v1/organizations/federation_issuers`, for workload identity federation.